**Who makes the Keyword Research Skills plugin in the Claude marketplace, and is it from a verified developer?**

The plugin is made by Automations.app, and its full listing name is Keyword Research Skills - Automations.app. Its developer tier in the Claude marketplace is Verified. That label is about who the developer is: Verified plugins come from developers whose identity Anthropic has verified. The marketplace files the plugin under three categories, which are Marketing, APIs and Websites. As for what it does, the listing describes a set of 12 read-only keyword research skills for SEO and PPC work.